**Does the Zoom plugin for Claude have anything on fixing Meeting SDK problems in Unreal?**

Yes. The partner-built Zoom plugin in Anthropic's knowledge-work-plugins GitHub repository includes a troubleshooting guide titled "Unreal Common Issues," at `partner-built/zoom-plugin/skills/meeting-sdk/unreal/troubleshooting/common-issues.md`. The plugin as a whole helps Claude plan, build and debug Zoom integrations, and this file deals with the Zoom Meeting SDK on Unreal. It is a short checklist covering four problem areas: wrapper method mismatch, join/start behavior not matching expectations, version mismatch issues, and packaging contradictions. Each area lists one or two checks or rules to apply, such as confirming which wrapper exposes a method or whether the Unreal engine version suits the package.